Writing a bootstrap function for a farm-equipment rental site, a developer wired up OpenTelemetry by hand so that Claude calls would be traced. The function sets a tracer provider and registers it, on the assumption that the library fills in everything else needed to carry a trace from one service to the next.

That assumption misses one piece. A propagator is the component that passes trace context along, for example by injecting it into request headers. When OpenTelemetry for PHP is built in code, it registers no propagator. A tracing setup for the Anthropic PHP SDK therefore sets one explicitly on the `Sdk::builder()` chain:

```php
use OpenTelemetry\API\Trace\Propagation\TraceContextPropagator;
use OpenTelemetry\SDK\Sdk;

Sdk::builder()
    ->setTracerProvider($tracerProvider)
    ->setPropagator(TraceContextPropagator::getInstance())
    ->buildAndRegisterGlobal();
```

The added `setPropagator(...)` call goes before `buildAndRegisterGlobal()`, and `new Client()` follows once registration is done.